**Q: A colleague told me Intercom approves roughly a fifth of its pull requests automatically, and that breakage went down afterward. Is that right?**

Yes, that matches what Intercom has shared, as cited by Anthropic Deputy CISO Jason Clinton in his July 21, 2026 article on securing Anthropic's AI-native software development lifecycle. Intercom auto-approves 19% of its pull requests. Its deployment doubled, while downtime from breaking code changes dropped 35%.

Clinton brings up Intercom to show that Anthropic is not the only organization to find value in automated review. He cites it alongside Anthropic's own experience of combining agentic and deterministic reviews in the continuous integration stage.